**Endless bounce between our authorization server and Claude during connector sign-up. Cause?**

Check whether your server reacts to `idp_hint=claude` more than once for the same request. Claude adds that parameter when a person chooses **Continue with Claude** while adding your connector, and it asks you to skip your login form and sign the person in with Claude.

Your authorization server should act on the parameter a single time for each request from Claude that it has saved. That limit is what prevents a person from getting trapped in a redirect loop. Signing in with Claude is in beta, so parameters and behavior can still change.